**`export-addin-data.sh` and `export-addin-data.ps1`**

`export-addin-data.sh` (macOS) and `export-addin-data.ps1` (Windows) are the scripts in Anthropic's `claude-for-msft-365-install` plugin that list or export a user's Claude Office add-in data. In each block the first line lists the data and the second exports it. The export includes sign-in credentials and connector tokens, so the output folder is to be treated as a secret.

```bash
./scripts/export-addin-data.sh                       # macOS: list
(umask 077; ./scripts/export-addin-data.sh --out ~/claude-export)
```
```powershell
.\scripts\export-addin-data.ps1                      # Windows: list
.\scripts\export-addin-data.ps1 -Out "$env:USERPROFILE\claude-export"
```